**Self-hosted sandbox or cloud environment, if my agent needs memory stores?**

*Using Claude Managed Agents on Claude Models on Google Cloud (Anthropic managed).*

Choose the cloud environment. Memory stores (beta) and self-hosted sandboxes (beta) are each available for Claude Managed Agents on this offering, but the combination is not: memory stores aren't supported in self-hosted sandboxes on Claude Models on Google Cloud (Anthropic managed). Any session that should use a memory store has to run in a cloud environment. Sessions that don't use memory stores can still run self-hosted, though you'll need to write your own worker, since the pre-built workers in the `ant` CLI and the Python, TypeScript, and Go SDKs don't support this offering.